**Q: I'm reading through the support-desk example in the single agent loop kit and wondering whether the code I see is what the recorded runs used. What's different now?**

The example was changed after both real-model runs, and the changes were checked offline only. The README of the single agent loop kit (GitHub repository anthropics/single-agent-loop-kit) lists five. Each task names the customer who is signed in. The runner checks task ids. A write by a subagent needs a write gate. The router, which sits in front of the example's six subagents, refuses a call it did not declare. Finally, `single_loop/`, the after version of the example, checks who owns a record.